**Decision guide: which Claude Admin API report answers the question?**

The Admin API administers an Anthropic organization, and several of its list endpoints report on limits and consumption. Accessors below use Python spelling and need an SDK release from August 26, 2026 or later. CLI commands use the `ant` tool.

**"What rate limits does the whole organization have?"** Use `GET /v1/organizations/rate_limits`. The Python method takes `model` and `group_type` parameters:

```python
client.beta.organization.rate_limits.list(model=..., group_type=...)
```

The shell version is `ant beta:organization:rate-limits list`.

**"What rate limits apply to one workspace?"** The workspace has its own endpoint, `GET /v1/organizations/workspaces/{id}/rate_limits`, reached in Python with the workspace ID:

```python
client.beta.organization.workspaces.rate_limits.list(workspace_id)
```

Run `ant beta:organization:workspaces:rate-limits list` for the CLI form. Both rate-limit lists paginate. On API version `2026-10-21`, their responses omit `group_type` without raising an error, and the value is read from `group.type`. The `group_type` query parameter is unchanged.

**"How much has been used?"** Usage analytics, which is in beta, is served at `/v1/organizations/analytics/usage`. Call `list` on `client.beta.organization.analytics.usage`, or run `ant beta:organization:analytics:usage list`.

**"What did it cost?"** Cost analytics, also in beta, is at `/v1/organizations/analytics/cost`, with `list` on `client.beta.organization.analytics.cost` and the command `ant beta:organization:analytics:cost list`. Both analytics endpoints serve Console and Claude Enterprise organizations alike.

**"Which API keys exist?"** List them through `client.beta.organization.api_keys`, which maps to `/v1/organizations/api_keys` and supports `list` and `update`. In the CLI the resource name has a hyphen: `ant beta:organization:api-keys list|update`.